**Q: For something like investor fees, where only one number is correct, should we just ask Claude to work it out each time?**

Anthropic's guide "The AI investment firm" describes a different approach. Some tasks are rule-based calculations with exactly one right answer, such as how much an investor owes in fees or whether a position breaches a risk limit. The guide says these tasks run as deterministic code, so the same data always gets the same answer and the logic can be tested and audited. Claude's part is to write that program, along with the tests that check it.